# Thought Experiment: Three Edits to `user_profile_id`

Suppose an Access Transparency event is altered after Anthropic commits it to your organization's transparency log (beta). The edit touches `user_profile_id`, the optional field of leaf version `0x02`. A leaf is the hashed record of the event in the log, and an inclusion proof ties that hash to the log's Merkle tree.

The verifier here supports versions `0x01` and `0x02`. The Activity Feed and the proof endpoints never tell it which version a leaf has, since only the leaf's own bytes in an entry bundle show that. It works from the served event instead. It rebuilds an entry under each version whose fields include every optional field served as a string, skips all other versions, and accepts a match on any rebuilt hash.

**The field is removed.** The event now has no optional field, so both versions are rebuilt, each without the key. The committed leaf has the key, so neither hash matches.

**The field is added.** Only `0x02` qualifies, and the string enters the entry. The committed leaf lacks the key, whether it is a `0x01` or a `0x02` leaf, so verification fails. Adding `""` ends the same way, because an empty string counts as a string and is copied into the entry.

**The value is changed.** The `0x02` entry contains different bytes and produces a different hash. If the new value is a number, boolean, array, or object, the verifier rejects the event outright, because an optional field may only be served as a string or `null`, or omitted.

All three edits fail whichever leaf the log holds. That guarantee applies to verifiers that rebuild a leaf version containing the field, which for `user_profile_id` means `0x02`.